**Q: I'm new to this. I turned our deck template into a skill with Anthropic's ppt-template-creator, and I want a heading with bullets underneath it inside one text box. How does the generated skill tell headings from bullets?**

It uses paragraph levels. The SKILL.md template in ppt-template-creator, a skill in the financial-analysis plugin of the anthropics/financial-services repository, treats level 0 as a section header and level 1 as a bullet point. The content is held as a Python list of `(text, level)` tuples, one tuple per paragraph:

```python
content = [
    ("Section Header", 0),
    ("First bullet point", 1),
    ("Second bullet point", 1),
]
```

Here "Section Header" is the heading, and the two level-1 items are the bullets beneath it. Each tuple's second value is assigned to that paragraph's `level` in python-pptx.